`xhigh` and `max` effort on Claude Opus 4.8 come with a companion recommendation: set a large max output token budget. Effort is the parameter that trades intelligence against token spend. A large budget gives the model room to think and to act across its subagents and tool calls. Begin at 64k tokens and adjust from that point.